**The task finished an hour ago, but `ps` still shows Claude Code on the remote machine. Bug?**

That's expected. In a Claude Desktop SSH session, which runs Claude Code on a remote machine, the session's Claude Code process stays alive after its task is complete. Quitting Desktop isn't a reliable way to end it either, because on Linux or macOS the process can outlast a disconnect. To end the process, archive the session, and do it while Desktop is connected to that remote machine. Administrators who want such a process gone should ask the user to archive it under that same condition.